**Q: If I run `/feature-dev` and pick an architecture, does Claude just start writing code right away?**

No. Anthropic's Feature Development Plugin (`feature-dev` in the claude-plugins-official repository) has a gate at the start of Phase 5, Implementation. That phase waits for your explicit approval, and building the feature begins only after you give it. By then the `/feature-dev` workflow has clarified the request in Phase 1, explored the codebase in Phase 2, waited for your answers to clarifying questions in Phase 3, and asked which architecture you prefer in Phase 4. The plugin's README states the condition twice for Phase 5: it "Waits for explicit approval" before starting, and "Implementation only starts after you approve".